**How deploy-preview finds the build output**

The deploy-preview workflow in Anthropic's archived `riv2025-long-horizon-coding-agent-demo` builds the app that the agent generated and deploys it to CloudFront. To locate the build output, it searches workspace subdirectories for `dist/`. A generated app that uses a different build output directory will not match that search, so the find pattern in `.github/workflows/deploy-preview.yml` has to be updated.